**Q: Do I need a try/except around `verify_token` from the sample `AuthSystem` in Anthropic's "Scaling agentic coding across your organization" guide? I assume an expired token throws.**

It doesn't throw for expired or invalid tokens. The method decodes the JWT (JSON Web Token), catches those two errors itself and returns a result dictionary:

```python
try:
    payload = jwt.decode(token, self.secret_key, algorithms=['HS256'])
    return {
        'valid': True,
        'user_id': payload['user_id'],
        'type': payload['type']
    }
except jwt.ExpiredSignatureError:
    return {'valid': False, 'error': 'Token expired'}
except jwt.InvalidTokenError:
    return {'valid': False, 'error': 'Invalid token'}
```

A `jwt.ExpiredSignatureError` is reported as "Token expired", and a `jwt.InvalidTokenError` is reported as "Invalid token". Callers read the `valid` key to learn the outcome.